**Q: I exported my Claude Desktop data this morning. The two computers sync from here, so I can hand the old one back to IT today, yes?**

Hold on to it until the move is finished. In Claude Desktop connected to Claude for Government, moving data with a zip export makes a copy. It does not set up a sync between the machines, and your data remains on the old computer.

Keep the old machine until you have completed the move on the new one, which includes importing the zip file under Settings, **Import and export**, and checking the dialog's report of what came over. When you no longer need the zip, delete every copy, since it isn't encrypted.